**Odd one: an image that the API rejected wiped out my subagent's scripts, but I remember the main agent's scripts surviving the same kind of problem. Is that a bug?**

That difference is expected in Claude Managed Agents (beta) with async tools, because the outcome depends on the thread. The error in question is an `exhausted` one, a `session.error` event with `retry_status` of type `exhausted`, raised because the Messages API can't accept an image, a document, a URL, or a file.

On a subagent's thread, it isn't a stop: the server ends the scripts that make the agent's tool calls, and closes those calls. On the primary thread, an error about an image, a document, a URL, or a file is a stop instead, so it doesn't belong to the group of errors that end scripts outright.